A paralegal at a textbook publisher is assembling a removal request for scanned chapters posted online. The company's counsel will sign it and has asked to see the exact words he will be swearing to.

The takedown skill in the ip-legal plugin of `anthropics/claude-for-legal` supplies them as the sixth element of a DMCA takedown notice, the accuracy and authority statement, adapted from the statute:

"I swear, under penalty of perjury, that the information in this notification is accurate and that I am the copyright owner, or am authorized to act on behalf of the owner, of an exclusive right that is allegedly infringed."

The wording answers the requirement in §512(c)(3)(A)(vi), and it covers either an owner or an authorized agent as signer. The skill warns before delivery that this is "a real statement, not a formality."